**Q: The agent is running a backup and a cleanup job together. Is there a gentle way to kill the cleanup and keep the backup?**

There is, with a caveat. In Claude Managed Agents with async tools (beta, header `managed-agents-2026-04-01`), you end part of the primary thread's work by sending a `user.message` that asks the agent to end it. The agent can list the thread's open scripts and end one of them, and the server then closes that script's open calls.

The caveat is that this is a request, and the agent might not act on it. If the cleanup script absolutely must end, send a `user.interrupt` event. That ends every open script of the threads it reaches, so a backup on the same thread would end too.